**Our script checks that each generated-file id starts with `claude_gen_file_` before asking the Compliance API for its metadata, and skips the rest. Is that a sensible safeguard?**

It is better to remove that check. In the Claude Compliance API, a generated-file id (`claude_gen_file_id`) is meant to be handled as an opaque string, so 'claude_gen_file_abc123' is just an example and not a format to parse or validate. Any id that `GET /v1/compliance/apps/chats/{claude_chat_id}/messages` lists under `chat_messages[].generated_files[].id` is accepted by the metadata endpoint, `GET /v1/compliance/apps/chats/generated-files/{claude_gen_file_id}`. Pass each listed id through exactly as you received it.